**Q: When an agent highlights a field during Zoom co-browsing, the customer sees that on their own screen too, correct?**

Correct, in the Form Completion Assistant use case from the partner-built Zoom plugin in Anthropic's knowledge-work-plugins repository. A support agent's annotations appear on the customer's screen, so the agent can highlight fields and guide the customer through the form. The use case calls this smart annotation guidance, and its example styles the highlight with an `.agent-highlight` class:

```css
.agent-highlight {
  border: 2px solid #0e72ed;
  box-shadow: 0 0 8px rgba(14, 114, 237, 0.6);
}
```

That rule gives the highlighted element a 2px solid `#0e72ed` border and a box-shadow. The use case builds this assistance on the Zoom Cobrowse SDK.